Consider two jobs for an agent on a self-hosted Claude Managed Agents server. In the first, it processes a set of loose files that no repository contains, and those files should be moved in and out of the session as data. In the second, it explains or reviews version-controlled code, or leaves edits on a branch for teammates to inspect. The second job is the one that calls for a Git repository attached to the session.